# Questions and Answers: Media Callbacks in the Zoom Video SDK for Linux

These answers follow the Linux API reference shipped in the Zoom plugin (anthropics/knowledge-work-plugins).

**Which interface receives raw video and share frames?**
`IZoomVideoSDKRawDataPipeDelegate` is the sink for both. Frames arrive in `onRawDataFrameReceived(YUVRawDataI420* data)`. Its second callback, `onRawDataStatusChanged(RawDataStatus status)`, reports either `RawData_On` or `RawData_Off`.

**What does a received frame say about itself?**
The `YUVRawDataI420` object, which holds raw I420 data, reports its size through `GetStreamWidth()` and `GetStreamHeight()`. `GetRotation()` returns one of four values: 0, 90, 180 or 270. The class also provides `GetSourceID()`, `GetTimeStamp()` and `IsLimitedI420()`.

**Does the frame class support reference counting?**
Yes, with three methods:

```cpp
virtual bool CanAddRef() = 0;
virtual bool AddRef() = 0;
virtual int Release() = 0;
```

**Where does audio arrive in a headless setup?**
`IZoomVideoSDKVirtualAudioSpeaker` is the virtual speaker for headless use. It receives an `AudioRawData*`, the SDK's PCM audio object, in `onVirtualSpeakerMixedAudioReceived`, `onVirtualSpeakerOneWayAudioReceived` and `onVirtualSpeakerSharedAudioReceived`. The one-way callback adds an `IZoomVideoSDKUser*` argument.

**Which callbacks are involved in pushing video into a session?**
Video injection uses `IZoomVideoSDKVideoSource`, which has five callbacks:

```cpp
virtual void onInitialize(IZoomVideoSDKVideoSender* sender,
    IVideoSDKVector<VideoSourceCapability>* supportCapList,
    VideoSourceCapability& suggestCap) = 0;
virtual void onPropertyChange(IVideoSDKVector<VideoSourceCapability>* supportCapList,
    VideoSourceCapability suggestCap) = 0;
virtual void onStartSend() = 0;
virtual void onStopSend() = 0;
virtual void onUninitialized() = 0;
```

`onInitialize` supplies the video sender, the list of supported capabilities and a suggested capability. The suggestion is passed by reference there and by value in `onPropertyChange`.